**How to archive a workspace on the Claude platform**

When an organization wants a workspace archived, the Claude platform's Workspaces API provides a dedicated endpoint for the job. The caller takes the workspace's ID, puts it in place of `{workspace_id}`, adds the segment `archive` at the end of the path, and sends the request with the POST method:

```
POST /v1/organizations/workspaces/{workspace_id}/archive
```

The API reference names this operation Archive Workspace.